**Firewall planning for a tool host**

When deciding which network rules a machine needs in order to execute Claude Managed Agents (beta) tool calls, allow HTTPS going out; nothing more is required. The process on the machine finds sessions by polling the work queue of its self-hosted environment. Pair that rule with a Linux or macOS operating system and a shell located precisely at `/bin/bash`, and the machine satisfies the host conditions for the `ant` worker, the environment worker that ships with the `ant` CLI.